Starting customer-managed encryption key (CMEK) setup on Claude Platform on AWS takes readiness on both the Anthropic side and the AWS side. Your organization must already have CMEK turned on, and your Claude Console role must be **Admin**. Over in the AWS account hosting the organization, you must be able to make a KMS key and give it a policy, abilities granted by `kms:CreateKey` and `kms:PutKeyPolicy`.